During a dependency review at a bike-share company, the engineer who owns the rider support chat notices that the model it calls is no longer the newest Opus. Her manager asks whether the chat is about to stop working or whether the change can wait for next quarter.

The chat calls Claude Opus 4.8 (`claude-opus-4-8`), which Anthropic released on May 28, 2026. Its lifecycle status is "Active (legacy)". The model is still available, so requests to it continue to be served, but it is no longer the current Opus model. That position belongs to Claude Opus 5.6, and Anthropic suggests that Claude Opus 4.8 users consider migrating to it. She can report that nothing is broken, and she can open a ticket to work through the migration guide that covers what changes from Claude Opus 4.8 to Claude Opus 5.6.